Lena, a DevOps engineer supporting a language port, has just approved the map and the rules. She assumed Claude would put its own configuration file in place, but it asks whether she has done so.

This follows the `code-migration` skill in Anthropic's Claude Code Migration Kit. After Step 1 is signed off, the skill tells Claude to confirm that the human has installed `.claude/settings.json` from `templates/settings.json`. Its instruction on who does the installing is direct: "never install it yourself".

Lena installs the file from the template. Claude then runs `prompts/03-stress-test.md`, which covers Step 2 of the kit's six-step process, stress-testing the rules, and which verifies the installation. One check comes before that prompt runs: Claude looks at the rulebook's §0 posture to see whether the migration is a redesign.